The MotherDuck integration in the Claude marketplace has seven tools for Dives, the interactive visualizations that it can create. They are `get_dive_guide`, `save_dive`, `read_dive`, `update_dive`, `delete_dive`, `list_dives` and `share_dive_data`. Dives let users save answers from their MotherDuck data and share them with their team.